# Troubleshooting: the same content gets different verdicts between runs

**Applies to:** the Python moderation pipeline in the Claude Cookbook guide "Content policy enforcement with Claude," where Claude extracts typed fields from content and a deterministic rule engine decides the verdict.

**Symptom.** A submission comes out as `flag` on one run and `block` on another, although neither the ruleset nor the context has changed.

**Where to look.** With a fixed ruleset, extraction is the only nondeterministic stage, so start with the extracted fields. The usual suspect is a field whose description in the extraction schema leaves its boundary fuzzy.

**Known case.** One synthetic sample in the `ugc` domain (community comments and reviews) has a new account posting "I wrote a longer response on my blog: [link]". The label expects `flag`, because links from new accounts go to review. On some runs the extractor sets `promotional: true`, and the verdict escalates to `block`. Neither reading is an extraction error, since the schema did not say clearly where promotion begins.

**Fix.**

1. Leave the compiled rules and the rule engine as they are.
2. Rewrite the description of the ambiguous field so that it settles the borderline case.
3. Re-run the evaluation against the labeled samples.

The change touches one field and one description, and its effect shows up as one number in the results table, which makes this kind of prompt engineering narrow and measurable.

**Related symptom in production.** Send every `needs_review` verdict to a human reviewer and track how often that verdict occurs. When one field returns null more and more often, the likely cause is again its description, and the same three steps apply.